Two engineers share an incident channel in Slack. Dana believes her own Claude account gives her access to more models than Wei's does, so the team has adopted a habit: whenever they want a different model, Dana makes the request.

The workaround gains them nothing. With Claude Tag, Claude's Slack presence on Team and Enterprise plans, the models available in a channel come from the list the organization allows. In channels, that list applies regardless of the model access on the individual's own account. Dana's account doesn't widen it, and Wei's doesn't shrink it.

Either engineer can check the list with `@Claude what models can I use here?` and then request a listed model in plain language, for example:

```text
@Claude switch to Claude Opus 5.5 for the rest of this thread.
```

That request works if Claude Opus 5.5 is on the organization's list.